A firmware team's Claude agent works with a code repository and several sensor logs in the same run. Their release script tracks attachments in a hand-kept table that drifts out of date, and they would prefer to ask the platform directly.

For Claude Managed Agents (beta), the Anthropic Java SDK offers `client.beta().sessions().resources().list(session.id())`. The entries in `.data()` form a discriminated union, meaning each entry is one of several kinds and code tests the kind before converting it:

```java
var listed = client.beta().sessions().resources().list(session.id());
for (var entry : listed.data()) {
    if (entry.isFile()) {
        var fileResource = entry.asFile();
        System.out.println(fileResource.id() + " " + fileResource._type());
    } else if (entry.isGitHubRepository()) {
        var repoResource = entry.asGitHubRepository();
        System.out.println(repoResource.id() + " " + repoResource._type());
    }
}
```

`isFile()` pairs with `asFile()`, and `isGitHubRepository()` pairs with `asGitHubRepository()`. Both variants expose `id()` and `_type()`.